A desktop stargazing planner written in Rust asks Claude what is worth observing tonight. Its author wants to trace those requests, see the prompts while debugging, and silence one client that another library already traces.

The Anthropic Rust SDK supports OpenTelemetry through a crate feature:

```bash
cargo add anthropic --features opentelemetry-0_33
```

`Traces::content_mode()` decides whether spans, the per-request trace records, include prompts and responses; the default `metadata_only` leaves them out. `Traces::max_content_bytes()` adjusts the 0.75 MB content limit of each span. `.conversation_id()` links calls into one conversation, and the ID is exported in both content modes, so it must not contain secrets or personal data. `OpenTelemetry::tracer_provider()` selects the provider that receives spans, and `OpenTelemetry::propagation()` can stop trace context and baggage headers. For the already-traced client, `.open_telemetry(false)` turns spans off. Passing `.open_telemetry()` overrides the option's environment variables as a whole.